The manager-report skill in the Common Room plugin finds a caller's teams by listing `Persona` objects whose `managedBy` field matches the caller's id. When that lookup returns nothing, the caller manages no team in Common Room. The skill then lets Claude fall back to the team found in `Me.personas`, but only if the user says that team is theirs. The other option it gives is to ask the user which team they mean.